A head of analytics wants colleagues across the company to be able to ask Claude for numbers from the data warehouse. She also wants her own team to have Claude change tables. Both groups need the same system, with different powers.

Claude Tag supports this through connectors, which are the tools and API keys that an admin gives Claude to do its job. Across an organization, different API keys can connect to the same service at different permission levels. Anthropic's example is nearly her situation: Claude might be given read-only warehouse access in a general channel and write access in the data team's private channel.

Her admin would use one key with read-only permission for the general channel and another key with write permission for the private one. What Claude can do to the warehouse then depends on the channel where the request is made.